Amira is reviewing a colleague's Model Context Protocol (MCP) server for a flower shop. One tool returns a field called `ref`, another expects a parameter called `target`, and neither has a description. The colleague assumes that the protocol tells clients these are the same value.

It does not. SEP-2567 (created 2026-03-11, status Final) expresses cross-call state through explicit handles, meaning IDs minted by the server, but it defines no protocol-level handle concept. Nothing marks a value as a handle to the client or the model. The link between one tool's output and another's input is inferred from naming and tool descriptions, not declared.

Amira suggests following the SEP's own example:

```text
create_basket()
add_item(basket_id, ...)
```

Here `create_basket` returns `basket_id`, and `add_item` takes the same name. She also asks for descriptions that state where the value comes from.